**Do I have to hold a streaming connection open to see what a Claude Managed Agents session has done? I'd rather just check in from a Java job now and then.**

No, you can poll instead of streaming. The Anthropic Java SDK lists a session's events through the beta namespace with `client.beta().sessions().events().list(session.id())`, and `autoPager()` lets you iterate the results in an ordinary `for` loop. Each event reports its type through `event.type()`.

```java
for (var event : client.beta().sessions().events().list(session.id()).autoPager()) {
    System.out.println(event.type() + ": " + event);
}
```

Here `session` is an existing Managed Agents session, and the loop prints each event's type followed by the event itself. This same list call is the one used to read history when reconnecting to a live stream.